To make a set of tools available to Claude across a Slack workspace, public channels included, first get the workspace's `slws_` ID from List Slack Workspaces in the Claude Tag API (beta, Claude Enterprise only). Then take the `capp_` ID of the Bundle, the named set of access to grant. A Python call to `bundles.targets.create` joins the two through a target whose type is `slack_workspace`.

```python
client = anthropic.Anthropic()

workspace_target = client.beta.organization.claude_tag.bundles.targets.create(
    "capp_011CZkZjLP1cWxj5EtMmdgbq",
    target={"type": "slack_workspace", "slack_workspace_id": "slws_011CZkZnWa7xPc3uJfZe5LgT"},
)
```